**Making Claude a specialist in one job**

A team that wants Claude to become good at a single job should give the job its own channel and connect the tools suited to it. The reason lies in how Claude Tag works: once Claude is added to a channel, its knowledge is made up of that channel's history, the instructions and memory stored there, and the connected tools. When all of these concern the same kind of work, Claude learns it well and becomes the channel's specialist.